**Q: I'm new to writing MCP servers. When a client sends back answers that I can't even parse, what do I return?**

Return a `JSONRPCErrorResponse` with an appropriate error code and message. Model Context Protocol SEP-2322 (Multi Round-Trip Requests, Final, created 2026-02-03) says a server SHOULD validate that the client's data is a valid `inputResponses` object, the object holding answers to the server's input requests, and that its contents parse correctly. Protocol errors that prevent processing, such as malformed JSON, an invalid schema or an internal server error, get the error response.

Missing information is handled differently. If the client left out something necessary, the server SHOULD ask again with a new `InputRequiredResult`. The SEP is a historical record, and the current MCP specification has the authoritative requirements.